**Q: Can I push `enforceConsoleSignInOrgList` from our bootstrap server or the admin console? That's where I'd normally change Claude Desktop settings.**

Neither route works for this key. `enforceConsoleSignInOrgList` makes Claude Desktop 5.11492.0 or later refuse Claude Console sign-ins to organizations missing from `forceLoginOrgUUID`, and the app reads it only from the managed profile that holds `forceLoginOrgUUID`. A value in the admin console or on a bootstrap server isn't read.

On Windows, also check the registry value type. If the key has a type that the app skips, it counts as unset, and Claude Desktop doesn't enforce the list. Deliver the whole profile as machine policy (`HKLM`) on Windows or as a machine profile on macOS.